A wedding planning assistant keeps one long chat per couple, often for months. To get its strict tools ready for Claude Opus 5.6, the developer strips nonstandard keywords from their schemas and plans to ship the cleaned definitions to every chat at once.

Timing matters here. Conversations on Claude Opus 5.6 need to be append-only: when a thinking block is sent back, the API checks that the `system` prompt, `tools` and messages before it haven't changed. A modified tool schema counts as an edit, and by default a failed check returns a "bound to a different conversation" 400 error.

Introduce the new schemas in new conversations where possible. If a running chat would fail the check, finish it on the current model unchanged, or have the API drop the failing blocks as a stopgap. That takes the beta header `thinking-binding-controls-2026-08-01` and `"prefix_mismatch_behavior": "drop_block"` under `thinking.block_binding`.